# Configuration review: a federation rule for a Claude API worker

In Workload Identity Federation, a workload exchanges a JWT from your identity provider for a short-lived Anthropic access token. A federation rule (`fdrl_...`) connects a federation issuer (the registered provider) to a service account (the non-human identity the token acts as). It sets match conditions, the target account, and the minted token's OAuth scope and lifetime. An engineer proposed these settings for one production worker:

| Setting | Proposed value |
|---|---|
| `subject_prefix` | `system:serviceaccount:prod:*` |
| `audience` | An exact audience value |
| `scope` | Left at the default |
| `token_lifetime_seconds` | 30 |

**Comment on `subject_prefix`.** The trailing `*` turns this into a prefix match, so any subject starting with `system:serviceaccount:prod:` passes this matcher. Only the worker should be admitted. Use `system:serviceaccount:prod:worker`, which is an exact match because it has no `*`.

**Comment on `audience`.** Keeping it is fine. Matchers can be combined, and Anthropic accepts the JWT only if all of them pass. It could not be the only matcher, though, because a rule must set at least one of `subject_prefix`, `claims`, or `condition`. If finer control is needed later, `claims` takes a map of exact claim values, and `condition` takes a Common Expression Language (CEL) expression for complex logic.

**Comment on `scope`.** The default is `workspace:developer`, equal in access to a workspace API key, which suits a worker that is replacing such a key. Some products fix the scope for rules built in their own flow: the create-tunnel modal for MCP tunnels produces `workspace:manage_tunnels` rules.

**Comment on `token_lifetime_seconds`.** A value of 30 is out of range. The field accepts 60 to 86,400 seconds and defaults to 3,600. If the goal is the shortest possible lifetime, set 60.